A team lead rolling out an AI coding agent is tempted to spend a week on configuration first. Deepgram, a speech-model startup, keeps its Claude Code setup small. The default engineering loop has three steps: start in plan mode, iterate until the plan is right, then let Claude execute and verify. Claude Code reaches the systems that engineers already work in, from Slack and Asana to GitHub and Grafana, over the Model Context Protocol (MCP). All of this runs on a `CLAUDE.md` file and a few slash commands. Kris Efland, Deepgram's VP of Engineering, gave the reason in Anthropic's case study: "A tight setup beats elaborate configs all day long."